**`set_changed_at` on organization approval activities**

`set_changed_at` is an optional date-time string, which may also be null, on the `parent_organization_centralized_management_organization_updated` activity in the Claude Compliance API feed (`GET /v1/compliance/activities`). That activity records changes in an organization's approval of its parent's Centralized Management setup. The timestamp acts as a version marker: it identifies the version of the proposed administrators that the approval, withdrawal or inclusion applied to. Reminder events do not carry it.